**I gave Claude a thumbs-down and now it won't talk in the thread**

*I thought the thumbs-down button under a reply was only a rating. After I clicked it, Claude posted something about being muted. How do I undo that?*

In Claude Tag, selecting thumbs-down under one of Claude's replies mutes that thread. Claude then posts a notice that begins `:mute: Claude is muted in this thread`. That notice also tells you the thread's session isn't stuck. There are two ways to bring Claude back, and both happen in the muted thread. You can @-mention Claude there, or you can send:

```
@Claude !unmute
```